Channel activity logs, group member lists, an account's public channels and a channel's retention policy are four things that Zoom's classic OAuth scope `chat_channel:read` does not list. The APIs for them (List channel activity logs, List channel members (Groups), List account's public channels, Get retention policy of a channel) appear under a scope that in turn omits List the members of a mention group. The Zoom plugin in Anthropic's knowledge-work-plugins repository names it `chat_channel:read:admin`, labeled "View all users' team chat channels".